# Which value wins? Three precedence rules in Claude Code

Several Claude Code behaviors can be configured from more than one place, and each has its own order of precedence.

## Prompt cache lifetime

The prompt cache TTL (time to live) for the main conversation can be `5m` or `1h`, the only two values that `CLAUDE_CODE_PROMPT_CACHE_TTL` accepts. The variable requires v2.1.242 or later and covers interactive, `-p` and SDK turns, plus the helpers running inline with them. The order runs as follows:

| Rank | Control |
|---|---|
| Highest | `FORCE_PROMPT_CACHING_5M` |
| Middle | `CLAUDE_CODE_PROMPT_CACHE_TTL` |
| Below both | the `promptCacheTtl` setting and `ENABLE_PROMPT_CACHING_1H` |

The outcome affects cost, because 1-hour cache writes are billed by the API at a higher rate.

## Corporate launcher

A launcher for the processes Claude Code starts from its own binary can be named in the `processWrapper` setting (v2.1.210 or later) or in the equivalent variable `CLAUDE_CODE_PROCESS_WRAPPER` (v2.1.208 or later, ignored on Windows). When both are set, the variable is used. The VS Code extension stands apart from this pair and configures its launcher through its own `claudeProcessWrapper` setting.

## Model selection under a host

Platforms that embed Claude Code and manage its provider routing set `CLAUDE_CODE_PROVIDER_MANAGED_BY_HOST`. In that case the host's model configuration outranks a managed model pin. Claude Code ignores keys such as `model`, `fallbackModel` and `modelOverrides` in managed settings, from any managed source, and variables such as `ANTHROPIC_MODEL` and the `ANTHROPIC_DEFAULT_*_MODEL` family in a managed `env` block. The exception is a managed `availableModels` allowlist, which continues to apply unless the host provides one of its own.